**Claude 101: scope and sequence**

Claude 101 is a course on Claude Academy that teaches people to use Claude for everyday work. It has 13 lessons, takes 2.5 hours, and includes 1 quiz. A completion badge is offered with it.

The course opens with the basics: what Claude is and how to have an effective first conversation with it. Prompting follows. Learners practice writing clear prompts, refining a prompt when the result misses what they wanted, and applying the AI Fluency framework to get better outcomes from Claude.

From prompting, the material moves to the features that support regular work. Projects, artifacts, and skills come first, and connected tools come after them, through Connectors, Enterprise Search, and Research. Chat, Cowork, and Code in the Claude desktop app appear along the way, so that learners see how each fits a different kind of task.

Two things close the course. The first is a set of role-based use cases that apply Claude to tasks across common roles. The second is a tour of five products:

- Claude Code
- Claude Tag
- Claude Design
- Claude for Microsoft 365
- Claude in Chrome

Read as a whole, the 13 lessons run from a learner's first message, through prompting and the core work features, to a look at the wider range of Claude products.